How can you tell whether extra reading is needed before removing an MCP tunnel in Claude Enterprise? Look at the tunnel's page in claude.ai. No **Connect tokens** section, a **Beta token**, or a **Beta** badge is what the page of a research preview tunnel looks like. For a tunnel of that kind, the guidance to go through first is titled "Upgrading from research preview".